**Decision guide: matching a research question to an IP Author workflow**

IP Author, a patent search and analysis plugin in the Claude marketplace, offers five guided workflows. Each workflow has a tool in the plugin's listing with a matching name, so the kind of research you need points to the name to look for.

| Kind of research | Tool with a matching name |
|---|---|
| Prior art | `prior_art_search` |
| Freedom to operate | `freedom_to_operate` |
| Patent landscape | `landscape`, `landscape_status` |
| Evidence of use | `evidence_of_use` |
| SEP essentiality | `sep_analysis` |

Patent-landscape research is the one workflow that matches two tool names, because the listing shows `landscape_status` as well as `landscape`.

Some questions fall outside the five workflows. For a comparison of examiners, which is a separate capability of the plugin, the matching tool name is `examiner_compare`. The listing also includes a tool simply called `search` and another called `filewrapper_search`.

Whichever row applies, the standing of the result is the same. According to the IP Author listing, what the plugin returns is research support, it is not a legal opinion, and qualified counsel should review it. If the question you need answered calls for a legal opinion, the output of `freedom_to_operate`, `sep_analysis` or any other IP Author tool is material to bring to counsel for that review.